**Official ASM schema repository on GitLab**

The Allotrope Simple Model (ASM) is a JSON-based standard for representing laboratory instrument data with semantic consistency. Its official JSON schemas are hosted on GitLab at https://gitlab.com/allotrope-public/asm/-/tree/main/json-schemas/adm. That address is given in the ASM schema overview, a reference file in the instrument-data-to-allotrope skill of Anthropic's bio-research plugin, which lives in the anthropics/knowledge-work-plugins repository on GitHub. The same overview says the official repository includes 65 technique schemas.